A transcription service has a customer whose usage has been billed to their research team's Claude organization, and finance now wants it charged to the production team's organization. The developer resends the approval link, but the page lists only the research organization.

That is how Linked billing works in Claude Platform OAuth, a beta service. Linking creates a connection, the record that ties a customer's Claude organization to their user profile in your organization. While the customer remains linked, the approval page offers just the organization that is already linked. To bill through a different organization of theirs, unlink the customer, then link them again with an approval for the other organization. Sending more approval links without the unlink won't make the production organization appear.